Marcus, a practice manager, reviews prep documents before they reach advisors and wants to know how fresh the numbers are and where they came from. In documents built by the `/pre-meeting` skill of Anthropic's Claude for Financial Advisors plugin, the Data Note near the top answers him.

Its "Sources and as-of" line lists each system read, the as-of date that system states, and any link its read returned. The "Analytics subject" line gives the name and date of the saved portfolio the analytics ran on, or says "built from today's holdings"; it is omitted when no analytics ran. A "Fee basis" line appears only when the document includes a read that carries the analytics platform's own advisory-fee assumption. In that case it states the assumption and how it differs from the reported performance. Otherwise the line is left out.